**Self-test: allowed or not on Claude Platform on AWS?**

Three IAM roles use Claude Platform on AWS. "The workspace" means `arn:aws:aws-external-anthropic:us-west-2:123456789012:workspace/wrkspc_01AbCdEf23GhIj`.

- **Role A** allows `CreateInference`, `CountTokens`, `GetModel`, `ListModels` and `GetWorkspace`, each prefixed with `aws-external-anthropic:`, on the workspace. This is the minimal policy for synchronous inference.
- **Role B** has the per-customer isolation policy: `aws-external-anthropic:*` on the workspace, and `aws-external-anthropic:CallWithBearerToken` on `Resource: "*"`.
- **Role C** has the managed policy `AnthropicReadOnlyAccess`, with its `Get*` and `List*` wildcards.

1. *A calls `POST /v1/messages` with an API key.* Not allowed. The policy presumes AWS SigV4, and a key needs a separate `Allow` for `CallWithBearerToken` on `Resource: "*"`.
2. *B creates a workspace.* Not allowed. The ARN silently filters out account-scoped actions, among them `CreateWorkspace`, `ListWorkspaces`, the encryption key actions and the account-scoped telemetry destination actions.
3. *B attaches an already-registered encryption key to its workspace.* Allowed, through `UpdateWorkspace`.
4. *B removes its workspace from a telemetry destination whose ID it knows.* Allowed, and so is adding it.
5. *B opens the Claude Console.* Not allowed. `AssumeConsole` binds to no workspace ARN, and a single-workspace role should not have it.
6. *B moves to SigV4 only.* The bearer token statement can be dropped.
7. *C reads user profiles, agents, environments, and usage and cost data.* Allowed.
8. *C reads the Activity Feed.* Allowed if the Compliance API is on.
9. *C fetches a vault's credential secret.* Never. Vaults, webhooks, telemetry destinations and registered key ARNs with their metadata are readable, while credential secrets, signing secrets, header values and key material are not.